When a build fails, a Go service asks Claude to explain the log. Its maintainer has seen Python examples that configure tracing with a dictionary and is looking for the Go equivalent.

The Anthropic Go SDK sets its OpenTelemetry behavior through option functions. A span is the trace record emitted for a request.

- `option.WithOpenTelemetryTracesContentMode()` controls whether prompts and responses enter spans; the default is `metadata_only`.
- `option.WithOpenTelemetryTracesMaxContentBytes()` changes the 0.75 MB content limit per span.
- `option.WithOpenTelemetryConversationID()` links calls into a conversation; keep secrets and personal data out of the ID.
- `option.WithTracerProvider()` chooses the provider that gets the spans.
- `option.WithOpenTelemetryPropagation()` can stop trace context and baggage headers while spans continue.
- `option.WithoutOpenTelemetry()` turns spans off for one client.

OpenTelemetry settings passed to the client in code override the matching environment variables as a whole, and omitted keys take their defaults.